`org_limit` appears next to `value` on each limit that the Set Workspace Rate Limits endpoint of Claude Platform's Rate Limits API returns, and it reports the organization's value for that limiter type. Comparing the two shows what will be enforced: the API stores an override even when it exceeds `org_limit`, yet the lower number is the one that applies. A change takes effect within about an hour, and until then the workspace's requests stay limited by the previous values. Claude Platform on AWS doesn't support setting workspace rate limits.